`defer_loading` marks a tool in a Claude API request so that its definition is loaded only when needed, through tool search. It matters because each tool definition attached to a request counts as input on every turn of the conversation. A few MCP servers are enough to bring the total to hundreds of definitions. Marking the extra tools `defer_loading` behind tool search keeps their schemas out of the input until Claude needs them.